Among the four models that require the `computer-use-2025-11-24` beta header for Claude's computer use tool, a single one is listed on Amazon Bedrock as well as on Amazon Bedrock (bedrock-runtime). That model is Claude Opus 4.7. Its desktop control is in beta wherever it appears, which also includes Claude Platform on AWS, Microsoft Foundry (hosted on Anthropic), the Claude API and both Claude Models on Google Cloud offerings (Anthropic managed and Google managed). A deployment on Microsoft Foundry (hosted on Azure) has no listing for Opus 4.7.